**Subframe: a design canvas inside a Claude chat**

Subframe is a plugin in the Claude marketplace for designing and editing user interfaces. Its central feature is a design canvas that appears in the chat itself. The listing calls Subframe a free Figma alternative in which a person can create or redesign web and mobile app screens, dashboards and websites.

The tool is a visual design tool built on HTML and CSS, the markup and styling languages of web pages. Subframe's listing sets out an aim for the results: mobile and desktop app screens and websites that reflect the user's own taste, "not generic AI slop." That phrase is the listing's own description of what the product tries to avoid.

Work in Subframe begins with inspiration drawn from real apps and landing pages. The user then looks at several variations of a design placed side by side on the canvas in chat and compares them. Every design can also be opened fullscreen, where it can be reviewed and edited visually, and this works on desktop as well as on phones.

Two features carry a user's choices from one screen to the next. According to the listing, Subframe learns the user's preferences. It also keeps design documents, which record the decisions the user has made so that new screens build on them. A person who has settled several questions while designing the first screens of an app therefore has those decisions on record when the next screen is designed.